**Preparing a session that can send files to a connector**

To get a session ready for testing uploads and downloads with your MCP server (an experimental feature), sign in to Claude Code using the same Claude account that holds the connector, and make sure no API key is set. Quit after signing in. The test itself runs in a fresh terminal as an interactive session, outside both plan mode and Don't Ask mode. Testers who received a specific version from Anthropic install it and disable auto-updates. Everyone else runs the newest build on the `latest` release channel.